Claude for Google Workspace, the beta add-on for Google Docs, Google Sheets and Google Slides, has two installation routes. A user can install it from the Google Workspace Marketplace. Alternatively, a Google Workspace admin can deploy it from the Google Admin console, either to a domain or to selected groups. Workspace admins can control who installs it.